To find out who created a service account's membership in a workspace, look in the Claude API's `ServiceAccountWorkspaceMember` object for a tagged actor ID that begins with `user_` or `svac_`. The value may also be null, so code reading it should allow for that. The field carrying this creator ID is `created_by_actor_id`, and it comes back in the response of Add Workspace To Service Account.